**Q: So I imported my memory into Claude and it kept my coding stack and current projects, but my favorite hiking spots are nowhere to be found. Did I mess up the paste?**

Not necessarily. Claude's memory is designed to focus on work-related topics, which makes Claude a more effective collaborator. As a result, Claude may not retain imported personal details unrelated to work, such as favorite hiking spots. Memory imports are also experimental, so Claude may not always incorporate everything. If you want a particular detail in memory, ask Claude in chat, or go to **Settings > Your Claude**, select "Manage" next to **Your memory** (**Settings > Memory** in the older Settings layout), and use the "Tell Claude what to change or remove" box.